By default, a request for a Managed Agents session's resources on the Claude API returns every resource the session has. A caller who wants smaller pages can cap how many resources each page holds, with 1000 as the ceiling. The cap is set with `limit`, an optional int32 query parameter on the beta List Session Resources endpoint. This request asks for at most 100 resources per page:

```
GET /v1/sessions/{session_id}/resources?limit=100
```